Nadia, a finance analyst at a logistics firm, rebuilds the same quarterly results deck by hand, pasting numbers into slides and redrawing charts. She already uses Python and wants a script to produce the slides.

Anthropic's PowerPoint skill fits this job. The Claude Cookbook notebook "Claude Skills for financial applications" (published October 15, 2025) generates a deck by passing a prompt together with a skills list, and the entry whose `skill_id` is `"pptx"` selects the PowerPoint skill:

```python
ppt_response, ppt_results = create_skills_message(
    client,
    executive_ppt_prompt,
    [{"type": "anthropic", "skill_id": "pptx", "version": "latest"}],
    prefix="executive_summary_",
)
```

Here `executive_ppt_prompt` is the text describing the slides, `client` is an `Anthropic` client, and `create_skills_message` is a helper defined in the notebook. Nadia needs an Anthropic API key and Anthropic's Python SDK 2.0.0 or later. The notebook sets its model to `claude-sonnet-5-5`.